**How to enforce a Claude Approvals policy in a repository with auto-merge or a merge queue**

Claude Approvals posts a check on GitHub pull requests that says who has to approve them, according to a policy file. These steps move a repository from observe mode, where the policy isn't enforced, to enforcement.

1. **Get the permission accepted.** Ask an owner of your GitHub organization to accept the Claude GitHub App's **Merge queues** permission. Until that happens, commits that the queue creates receive no check, and entries wait wherever GitHub requires it.

2. **Ask for a person on every path.** Auto-merge or a queue, paired with a policy that needs no person's approval, lets a change land with no one acting. Add this rule to your root policy file:

```yaml
# .claude/approvals.yml
version: 1
rules:
  - purpose: "A change takes one person who isn't an author."
    paths: ["**"]
    nested: inherit
    verdict:
      claude: comments
      seats: [{ count: 1, from: [humans, "!pr/authors"] }]
    advisory: [claude/code_review]
```

   If you have an organization policy, a repository rule can replace its rules, even stricter ones. Set `nested: inherit` on each organization rule that you want to keep before you add yours, knowing that this affects every repository the organization rule matches. A machine user, an account that a script or agent drives, can fill a `humans` seat. Exclude one by login, as in `[humans, "!pr/authors", "!acme-ci"]`.

3. **Require and enforce.** Make **Claude Approvals** a required check in GitHub and enforce the policy. The check blocks a merge only where it is required.

4. **Rerun the check on open pull requests.** Every open pull request that was only observed needs a rerun before you queue it. One that you queue first can merge without meeting the policy.